**Question:** I revived an old side project that calls Claude Sonnet 3.5 and every request errors out. Is it my code? Should I just bump it to Sonnet 3.7?

**Answer:** The model itself explains the errors. Anthropic retired the Claude Sonnet 3.5 models on October 28, 2025, and all requests to them return an error, however correct the rest of your code is. The project has to call a different model.

Claude Sonnet 3.7 is a poor replacement, because Anthropic announced its deprecation that same day, October 28, 2025. These were two separate actions: Sonnet 3.5 was retired and stopped serving requests, while Sonnet 3.7 had its deprecation announced. Pick a model that is not deprecated, and check the Model deprecations page in the Claude documentation before you choose.